**Referee's guide: assessing a claimed saving from model routing on the Claude API**

A colleague reports that a difficulty router, a component that predicts how hard a request is and chooses a model accordingly, changes the cost of a Claude-powered app. Three questions establish whether the report can be accepted.

*Which traffic was it priced on?* A router can be priced only on the full traffic frame. Evaluated on a hard subset, it defeats itself: every request routes to the big model, and the routing overhead purchases nothing. A projected saving on the full distribution is also incomplete, because it remains paper-only until the difficulty predictor has been tested. Ask to see that test.

*Which model actually served each arm?* An arm is one configuration under evaluation. Its recorded model id should come from the API response. An id copied out of the configuration file does not verify serving identity, and an arm is not believed until that identity is verified.

*Which data produced the headline number?* Reports often say "measured on the test split". Find out whether that split's score was used to choose winners round by round. If it was, the split is a selection set whatever its name, and it is not a holdout. The headline should come from confirm runs registered in advance, and some shrinkage from training scores to holdout scores is expected.

Return the report with a request for whichever item is missing: a full-distribution run with a tested predictor, response-side model ids, or the pre-registered confirm result.